Two signals tell a client tailing a Claude Managed Agents session that it may leave its loop. One is termination of the session, which needs no further test. The other is an idle notice, which counts only after its stop reason has been inspected, because an idle event marked as requiring action is not an exit. Written for the TypeScript SDK, the first condition is `event.type === 'session.status_terminated'` and the second is `event.type === 'session.status_idle' && event.stop_reason.type !== 'requires_action'`.